# Design note: an internal service layer over Claude Managed Agents

**Context.** Our service starts agent sessions in cloud sandboxes (`type: cloud` environments, where each session gets its own fresh Linux container). This note records the platform facts that shape the wrapper.

**One API behind the feature.** Cloud sandboxes are reached through the Managed Agents API. That API has beta status and is listed for all models on the Claude API, on Claude Platform on AWS, and on Claude Models on Google Cloud (Anthropic managed). The listing is the same for the three platforms, so the wrapper shows callers a single "beta" label with no per-platform variation.

**One header constant.** Cloud environments require the beta header `managed-agents-2026-04-01`. We define the value once, in Python:

```python
MANAGED_AGENTS_BETA = "managed-agents-2026-04-01"
```

**One data-handling entry for three endpoints.** Our catalog of external dependencies needs a row for each endpoint that we call. The status is identical for all three:

| Endpoint | HIPAA | Zero data retention (ZDR) |
| --- | --- | --- |
| `/v1/agents` | Not eligible | Not eligible* |
| `/v1/sessions` | Not eligible | Not eligible* |
| `/v1/environments` | Not eligible | Not eligible* |

*Self-hosted Managed Agents under Legacy ZDR is the exception. Our service uses cloud sandboxes, so the exception does not apply to it.

**No per-feature HIPAA flag.** An early draft proposed tracking HIPAA status separately for each Managed Agents capability. We dropped the idea because the HIPAA ineligibility covers all Managed Agents sub-features, cloud sandboxes among them. The catalog records it once, at the product level.